**Q: I've got a streaming chat app and just added `fallbacks` to my requests. Once another model has stepped in, what do I parse, and what goes into the next message?**

Both questions belong to the "Server-side fallback responses" page of the Claude Platform reference. Server-side fallback is the mechanism you enabled with the `fallbacks` field, in which another model takes over a refused request.

The page defines what a response holds after a fallback, and it covers both cases, with streaming and without. Your app streams, so write the parser against the streaming description. The page also specifies what to send back on the next turn. In a multi-turn chat, follow that guidance when you build the follow-up request after a fallback.